**Sending two Claude betas at once on Google Cloud**

*Hi all! My HTTP client adds a separate `anthropic-beta` header line for every beta I turn on. I've got two enabled for Claude on Google Cloud, and only one of them seems to do anything. Are they incompatible, or am I doing something silly?*

Repeated headers are the likely cause. Google Cloud reads only one `anthropic-beta` header and ignores the others, so one of your names never arrives. Send a single header and separate the names with commas:

```http
anthropic-beta: thinking-binding-controls-2026-08-01,mid-conversation-tool-changes-2026-07-01
```

Use this one-header form wherever Claude betas travel by header. If a beta still has no effect, check whether the platform accepts it, because not every platform accepts every beta. Amazon Bedrock's InvokeModel API takes names in the body's `anthropic_beta` array instead.